Client intent, as the `auto` tool permission defines it in a Claude Managed Agents (beta) multiagent session, has exactly two sources. Both are on the primary thread: the text of `user.message` events and the description in a `user.define_outcome` event. Under `auto` the server decides on tool calls, and no other session text counts as intent. That other text is not invisible, however. The server can read it, and it can sway a decision, even toward allowing a call.